In Claude Platform reporting, the Usage and Cost Analytics API is the API to choose when building a new usage or cost integration. It is in beta, and it reports usage and cost with more grouping and filtering dimensions than the older Usage and Cost API. That older API is legacy and remains supported for Claude Console organizations. An integration that already calls it can be migrated to the Usage and Cost Analytics API.